Lena leads marketing at a bike retailer. She keeps a text file of reminders that she pastes into Claude: follow the brand rules, draft blog posts in the house structure, deliver the monthly summary as a PDF.

All three reminders match example uses of Skills in the Claude apps: process guidelines such as brand or legal guidelines, blog drafting, and PDF creation. Skills are folders of instructions, scripts and resources that Claude loads for specialized tasks. PDF creation is already among Anthropic's built-in Skills, which Claude invokes automatically when relevant. For brand rules and blog drafting, Lena creates custom skills by starting a chat, describing each one, uploading her style guide, and clicking Save skill. Code execution and file creation must be enabled. Her uploaded custom skills aren't visible to colleagues until she shares them.